The progress panel in a wedding-planning app goes blank for long stretches. It happens whenever the agent asks the app to check a venue's availability, a lookup that takes most of a minute. The developer suspects the network.

The cause is the shape of the reading loop. The app drives a Claude Managed Agents session (beta) from the Rust SDK with the basic event-stream loop:

```rust
while let Some(event) = stream.try_next().await? {
    match event { /* handle the event, run tools, ask for approval */ }
}
```

This loop answers one tool call at a time. The venue lookup is a custom tool, one that the app's own code runs. While the `match` arm waits for it, `try_next()` isn't called, so no further events are read. A slow human approval has the same effect. Moving slow work into `tokio::spawn`, or `spawn_blocking` for blocking code, lets the loop keep reading.